**Microsoft Entra tenant changes carry no entity type in Claude Enterprise audit logs**

Someone filtering a Claude Enterprise audit log export by entity type won't locate Microsoft Entra tenant connections or disconnections that way, because those two events have no entity type. They share a listed date added, 2026-11-23. The way to find them is by name in the `event` column: a connected tenant shows up as `org_entra_tenant_linked`, and a disconnected tenant shows up as `org_entra_tenant_unlinked`. Audit logs are limited to Enterprise organizations.